Tomás edits technical manuals and reads long Claude Code replies in fullscreen mode. Whenever he spins the mouse wheel to go back a few paragraphs, the view picks up speed and overshoots the passage he wanted. He has started nudging the wheel one notch at a time.

What he is fighting is mouse-wheel scroll acceleration, and Claude Code has a setting that controls it. Version 2.1.174, released June 12, 2026, added `wheelScrollAccelerationEnabled`, which lets a user disable that acceleration in fullscreen mode. Tomás turns the setting off in his Claude Code settings.

The setting was described for mouse-wheel scrolling in fullscreen mode, which matches how he works. Running `claude --version` shows his installed version, and the setting arrived with 2.1.174.